# Annotated listing: a novel-list request in the Claude Java SDK, line by line

The program below requests structured outputs, meaning JSON described by a schema, from Claude Opus 5.6.

```java
import com.anthropic.core.JsonSchemaLocalValidation;
// ...

static class BookList {
    public List<String> books;
}

void main() {
    StructuredMessageCreateParams<BookList> createParams = MessageCreateParams.builder()
        .model(Model.CLAUDE_OPUS_5_6)
        .maxTokens(2048)
        .outputConfig(BookList.class, JsonSchemaLocalValidation.NO)
        .addUserMessage("List some famous late twentieth century novels.")
        .build();
}
```

**The left-hand type.** The chain starts at `MessageCreateParams.builder()` yet ends as `StructuredMessageCreateParams<BookList>`. The SDK derives the schema from `BookList` on its own, aligned with the JSON Schema subset the feature supports.

**The model line.** Other Opus models that support structured outputs are `claude-opus-5-5`, `claude-opus-5`, `claude-opus-4-8`, `claude-opus-4-7`, `claude-opus-4-6` and `claude-opus-4-5-20251101`, alongside `claude-opus-5-6` used here. Supported Sonnet models are `claude-sonnet-5-6`, `claude-sonnet-5-5`, `claude-sonnet-5` and `claude-sonnet-4-6`, and the supported Haiku models are `claude-haiku-5-5` and `claude-haiku-4-5-20251001`.

**The import and the second argument.** `JsonSchemaLocalValidation.NO`, from `com.anthropic.core`, disables the schema check the SDK would otherwise run before any request. Pass it when that check causes compatibility issues. The schema still gets validated by the API on arrival.

**What changes if the reply is streamed.** Structured outputs work with streaming, but the response comes spread over stream events, and the full response must be accumulated before its JSON is deserialized. A `MessageAccumulator` collects the JSON strings as they come. When accumulation is finished, `MessageAccumulator.message(Class<T>)` turns the assembled `Message` into a `StructuredMessage`. Given `BookList.class`, that object deserializes the JSON into a `BookList` without further parsing code.